`auto` is the permission policy to use for most tools in Claude Managed Agents, which is in beta. It has the server determine whether a tool call is allowed, denied, or sent to you as a question. On Anthropic-hosted Claude Managed Agents, the checks that `auto` performs aren't billed. The two other policy types are `always_ask` and `always_allow`.